Three temporary realm edits can stop any agent in a self-hosted Claude Managed Agents deployment that uses Keycloak for workload authorization grants: changing the MCP server's URL in the scope mappers, the **Custom audience mapping** value, or the executor's claim name. Only the role removal lacks this effect. For that reason, the Keycloak tests are repeated after any upgrade at a time when no agent is working. A failed test likewise means fixing that check and running all of the tests again.